**Making tools available on first and follow-up requests**

Tool definitions travel with each request in the Claude Cookbook's Python customer service agent of April 3, 2024. When the code sends a tool's result back to Claude through the Messages API, it includes the tool list again, using the same call as for the opening message:

```python
client.messages.create(model=MODEL_NAME, max_tokens=4096, tools=tools, messages=messages)
```

Here `MODEL_NAME` is set to `"claude-opus-5-5"` and `messages` holds the conversation being sent. The list defining `get_customer_info`, `get_order_details` and `cancel_order` goes in the `tools` parameter.